Skills are folders of instructions, scripts, and resources that Claude loads dynamically to improve its performance on specialized tasks. A skill teaches Claude how to complete one kind of task in a repeatable way. Typical uses include creating documents that follow a company's brand guidelines, analyzing data with an organization's specific workflows, and automating personal tasks. The feature requires code execution to be enabled.